A timeout in the logs looks like last month's hung service, and restarting seems obvious. The resemblance may mislead: "A signal that pattern-matches to a known failure may have a different cause." For that reason, an agent about to restart, delete, edit a config, or otherwise change system state should first check that the evidence supports that specific action. This requirement closes the autonomy block, the system prompt addition recommended for Claude Fable 5.1 agents that run unattended on the Claude API.